Architects at Noor's firm review drawings in video sessions, annotate them and send each other files. She is finishing the Linux client and needs the events for failed views, annotations and transfers. In the Zoom Video SDK for Linux they belong to the C++ callback interface `IZoomVideoSDKDelegate`. The API reference in the partner-built Zoom plugin (anthropics/knowledge-work-plugins) lists:

```cpp
// Canvas
virtual void onVideoCanvasSubscribeFail(ZoomVideoSDKSubscribeFailReason fail_reason,
                                       IZoomVideoSDKUser* pUser, void* handle) = 0;
virtual void onShareCanvasSubscribeFail(ZoomVideoSDKSubscribeFailReason fail_reason,
                                       IZoomVideoSDKUser* pUser, void* handle) = 0;

// Annotations
virtual void onAnnotationHelperCleanUp(IZoomVideoSDKAnnotationHelper* helper) = 0;
virtual void onAnnotationPrivilegeChange(IZoomVideoSDKUser* pUser, bool enable) = 0;
virtual void onAnnotationHelperActived(void* handle) = 0;

// Video Alpha Channel
virtual void onVideoAlphaChannelStatusChanged(bool isAlphaModeOn) = 0;

// File Transfer
virtual void onSendFileStatus(IZoomVideoSDKSendFile* file,
                             const FileTransferStatus& status) = 0;
virtual void onReceiveFileStatus(IZoomVideoSDKReceiveFile* file,
                                const FileTransferStatus& status) = 0;
```

Both canvas callbacks pass a failure reason, the user and a `void* handle`, so Noor can log them the same way. `onAnnotationHelperActived` has to be spelled exactly so. The alpha channel callback passes one boolean. Sending and receiving use different file types but share `const FileTransferStatus&`.